Order matters when a Claude Managed Agents (beta) session needs an input file: the upload comes before session creation. Import Node's `fs` module, open the local file as a read stream, and pass that stream as `file` to the TypeScript SDK method `client.beta.files.upload`. Only then is there an ID for the session to mount.

```typescript
import fs from "fs";

// Step 1
const file = await client.beta.files.upload({ file: fs.createReadStream("data.csv") });

// Step 2
const session = await client.beta.sessions.create({
  agent: { type: "agent", id: agent.id, version: agent.version },
  environment_id: environment.id,
  async_tools: { type: "enabled" },
  resources: [{ type: "file", file_id: file.id, mount_path: "/data.csv" }],
});
```